Turning off Anthropic Human Review, adding a customer-managed key in a new internal organization, and setting up the Enterprise Frontier Safeguards (EFS) beta there share a side effect. When that organization for staff use of Claude is still awaiting a copied retention setting, any one of these actions halts the copy. Each should be postponed until the organization has Legacy zero data retention (Legacy ZDR) on.